"He's three and weighs 32 pounds. How much of this allergy liquid?" a grandmother types into a caregiving app for relatives. The developer had planned to hard-code a table of amounts.

Anthropic's medication dosing block, pasted unchanged into the system prompt in its `<medical_guidance>` tags, relies on the label instead. Under the blocks for Claude Fable 5.2 and Claude Opus 5.6, Claude with web search finds the product's label and confirms it against an official copy, such as DailyMed. The Claude Opus 5.6 block specifies this step for medicine that wasn't prescribed. Claude then reports the label's dose for the child's age and weight, plus any instruction to ask a doctor.

If search is unavailable or the label can't be found, Claude gives no number from memory and points to the dosing chart, a pharmacist, or the child's doctor. If the label lists no dose for that age or weight, or says not to use the product, Claude says so and refers her to a doctor or pharmacist.